**"Deprecated" is stamped on Claude Opus 4.5. In my last job that word meant "broken, don't touch." Same thing here?**

Not on Claude Platform. For Claude Opus 4.5, the Deprecated status says two things at once: the model remains functional, and it is no longer recommended. Your requests to it aren't broken by the label.

The status does come with an end date, since Claude Opus 4.5 retires on January 22, 2027. It also comes with a named destination. Claude Opus 5.6 is the current Opus model and the recommended replacement, and it has a migration guide that covers what changes when moving from Claude Opus 4.5.